A cloud administrator at a film-subtitling studio is asked to approve a policy that lets Claude use the studio's encryption key for chosen workspaces. Her questions are who receives access and what that party may do.

The answers are in the workspace-limited `AllowAnthropicCMEKCrypto` statement of the AWS KMS key policy, part of Anthropic's customer-managed encryption key (CMEK) setup:

```json
{
  "Sid": "AllowAnthropicCMEKCrypto",
  "Effect": "Allow",
  "Principal": {
    "AWS": "arn:aws:iam::915198916910:role/anthropic-cmek-client-us"
  },
  "Action": ["kms:Encrypt", "kms:Decrypt"],
  "Resource": "*",
  "Condition": {
    "StringEquals": {
      "kms:EncryptionContext:anthropic:org_uuid": ["<ORGANIZATION_UUID>"]
    },
    "StringEqualsIfExists": {
      "kms:EncryptionContext:anthropic:compartment_uuid": ["<COMPARTMENT_UUID>"]
    }
  }
}
```

The principal is Anthropic's role `arn:aws:iam::915198916910:role/anthropic-cmek-client-us`. The statement allows it two actions, `kms:Encrypt` and `kms:Decrypt`, with `Resource` set to `"*"`. The grant is subject to two conditions: one on the studio's Anthropic organization ID, and one on the compartment IDs that identify its allowed workspaces. A key that already protects data needs one more statement.